Olga, a freelance translator, lets an AI agent visit unfamiliar websites for her and asks what a shady page could reach.

In Claude Duet, Anthropic's agent, the browser runs on its own cloud machine, and whatever a site runs stays there. The site's code and cookies don't reach Claude Duet's memory or Olga's connected apps. None of the agent's commands can read cookies out of the browser.

Some material does cross back: the page's text, screenshots if they are used, and downloads. The agent has to read these to do its job. Anthropic gives this as the reason Claude Duet has other checks, and the reason it also uses the prompt-injection safeguards described in Anthropic's browser-use research. Prompt injection means instructions planted in content the agent reads, such as text hidden in a page.